**New here. Does Anthropic ship any ready-made Skills for office files, and where can I use them?**

Anthropic provides pre-built Agent Skills for common document tasks, covering four formats: PowerPoint, Excel, Word, and PDF. Agent Skills are modular capabilities that package instructions, metadata, and optional resources for Claude, and these pre-built ones save you from authoring a Skill yourself. They are available on claude.ai, on the Claude API, and on some cloud platforms, so confirm availability before counting on them in a particular cloud. With the Messages API, you list the Skill's `type` and `skill_id` in `container.skills` and include the code execution tool.